**`client.messages.create` with an image**

`client.messages.create` is the Anthropic Python SDK call that sends an image request to the Claude API in the Claude Cookbook image tutorial (March 3, 2024). The client comes from `Anthropic()`, imported from the `anthropic` package. Three arguments are passed: `model` is `"claude-opus-5-5"`, `max_tokens` is `2048`, and `messages` is `message_list`, a list whose user message contains the image block and the text prompt.

```python
from anthropic import Anthropic

client = Anthropic()
MODEL_NAME = "claude-opus-5-5"
response = client.messages.create(model=MODEL_NAME, max_tokens=2048, messages=message_list)
```